The valuation and price target in an equity research initiation report come from DCF (discounted cash flow) and comparable companies work, which cannot start until the Task 2 financial model exists. The findings are written up in a .md valuation analysis, while new Excel tabs go into that existing Task 2 file. This step is Valuation Analysis, Task 3 of the initiating-coverage skill in Anthropic's GitHub repository anthropics/financial-services.